# Decision Guide: Choosing a Supervision Model in Claude for Law School Clinics

Anthropic's Claude for Law School Clinics plugin (`legal-clinic`, in the claude-for-legal repository) does not impose one review process. Its README calls a formal workflow "a genuine open question", since some clinics want a hard gate and others find one overly prescriptive for their supervision structure. The cold-start interview, the professor's one-time setup, therefore asks for a choice among three models.

**If you want a hard gate, choose the formal review queue.** Output bound for a client or a court waits in a queue, the professor approves it, and everything is logged. The supervisor-review-queue skill is active only under this choice.

**If you want warnings without a queue, choose configurable flags with informal review.** Certain triggers label outputs on flagged topics `CHECK WITH [PROFESSOR] BEFORE SENDING` or `BEFORE FILING`. No queue mechanism is involved.

**If your existing structure already does the work, choose lighter-touch.** Standard safeguard labels go on everything, and the professor supervises through case rounds, one-on-ones and the like.

Some protections do not depend on the model. According to the README, every output from every skill includes four safeguards:

1. An AI-assisted label requiring student analysis and attorney review.
2. Confidence indicators such as `[UNCERTAIN: ...]` where the skill is genuinely unsure, instead of a guess.
3. Verification prompts that name specific things to fact-check before relying on the output.
4. Ethical reminders calibrated to the task.

They are designed to reinforce the clinical education model, in which the student does the thinking and the plugin handles the heavy lifting around it.

The decision is reversible. To switch models later, edit this file:

```
~/.claude/plugins/config/claude-for-legal/legal-clinic/CLAUDE.md
```

That path is version-independent, so the configuration survives plugin updates.